# Decision guide: which Claude Cowork feature fits an HR survey need

**You want a general toolkit for people operations.** Add the Human Resources plugin for Claude Cowork. Its scope spans recruiting, onboarding, performance reviews, compensation analysis, and policy guidance.

**You need a report on headcount, attrition, diversity, or org health.** Use the plugin's `/people-report` skill.

**You are planning headcount, designing an org, or optimizing team structure.** Use the plugin's `/org-planning` skill.

**You want survey themes broken down by org, tenure, and manager.** Add the Gusto connector, which pulls headcount and team structure. A connector links Claude to one of your tools; you add one per tool and control its permissions and access. Google Drive is also suggested for engagement survey analysis.

**Some open-ended responses were dropped in a survey channel.** Connect Slack so that Claude can read them. This connector is optional.

**You don't want to restart the analysis by hand each survey cycle.** Use a scheduled task. Open Scheduled in the sidebar, or ask Claude for one that writes the People brief, the one-page survey summary:

```
Set up a scheduled task for every Monday at 9am: if a new export is in People/engagement-<quarter>, run /org-planning against it and write the People brief and action plan to that folder.
```

**Several HRBPs (HR business partners) write briefs from different survey tools.** Share your customized `/org-planning` skill. It brings your anonymization rules, segment thresholds, and action-plan format with it, so briefs come out in one shape and leaders see consistent readouts from Lattice, CultureAmp, or a Google Form.